A QA tester takes screenshots of a desktop app, pastes them into Claude, and then performs each suggested click himself. He'd like Claude to look at the screen and operate the app. On a Claude Enterprise plan, the custom role capability for that is "Computer use (beta)," which lets Claude see the screen and use the apps the user allows.

It covers Chat and Cowork unified, Claude Code (the Code tab in Claude Desktop, and the terminal on a Mac), and Claude Duet for Mac. If the tester's member role is "Custom," an Owner can grant it in Organization settings > Roles. Roles set to "All capabilities" include computer use, while "All generally available" roles don't, unless they're left selected when computer use is turned on. The beta is rolling out to organizations gradually, so his company may not have it yet.